**What does `EnvironmentWorker` do, in a sentence or two? It showed up in a repo I inherited that uses Claude Managed Agents.**

It is the SDK helper that drives a self-hosted sandbox, meaning an environment with `config.type: "self_hosted"` where tools execute on your infrastructure. The class wraps the poll -> dispatch -> tool-execute loop: it polls Anthropic's work queue, dispatches the work and runs the tools. In Python the import is:

```python
from anthropic.lib.environments import EnvironmentWorker
```

Expect the process to stay alive if the repo calls `.run()`. That method is the always-on loop and keeps going until it is cancelled, so a script that doesn't return after finishing one session's work is behaving as designed.